**`thread_not_found`, `thread_already_continued`, `thread_continue_in_flight`**

These three error codes can come back from a continue request, the kind of Messages API request that extends a Claude API message thread (beta, header `message-threads-2026-08-12`) with new messages only. The SDK thread helper, which manages threads for you, reacts to all three in the same way. It performs a replay: the full conversation is sent once in a new create request, the request type that starts a thread. Your code doesn't have to build that create request when it works through the helper.